Generating thousands of article summaries from one long set of instructions is a job where a developer does not have to pick between Claude's two cost reducers. Submitting the work asynchronously earns one discount, cache hits on the repeated instructions earn another, and these can be combined. Not every request will hit the cache, though: requests run concurrently and asynchronously, which makes hits best-effort. The pairing in question is prompt caching inside the Message Batches API.